Claude Cowork is a mode of Claude that lives inside the Claude desktop app. In this mode, Claude works on tasks alongside the person using it. Anthropic presents Cowork as a different way of working with Claude entirely, not as a smarter chatbot. The introductory video for the feature gives it the tagline "Claude Code for the rest of your work," borrowing the name of Claude Code, the desktop app's mode for building software.